**Q: HIPAA org, Claude Science already set up. We only want shell commands over SSH. Can I leave Members' computers off?**

No. In a HIPAA organization, SSH needs **Members' computers** on, even for shell commands. After setting up Claude Science, an Owner turns it on in **Organization settings > Claude Science** and accepts the notice. The setting lets members run code in a virtual machine on their Mac or Windows PC.

On the same page, choose whether to allow **SSH**. It starts off, unless it's already on for the standalone Claude Science app. Shell commands over SSH run with no sandbox. Claude Science isn't HIPAA eligible or covered under your Business Associate Agreement, so protected health information must stay out of it.